`analysis/$system/RULE_REVIEWS.md` is written by the `modernize-review` command of Claude Code's code-modernization plugin from the verdicts in `RULE_REVIEWS.json`. It holds a short paragraph, then a table sorted by rule number with the columns `Rule | Verdict | When | Title | Note`. The command then refreshes the report:

```
python3 "${CLAUDE_PLUGIN_ROOT}/scripts/build_report.py" $system
```

That refresh is a convenience. If it fails or `python3` is missing, Claude is told to say so in one line and carry on.